Whether you must install QEMU and its supporting packages by hand depends on how Claude Desktop reached your Linux machine. A directly installed .deb file leaves that job to you, with separate package lists for x64 and arm64. Claude Cowork uses these packages when Claude runs commands locally. The route that brings them in automatically is installing Claude with `apt install` from Anthropic's apt repository, which is also the recommended method because updates then arrive with regular package updates. Claude Desktop on Linux is in beta.